`base.UserMessage` wraps text as a user message in a Python FastMCP prompt function, which supplies pre-built instructions from an MCP (Model Context Protocol) server. The function can assemble its text with an f-string, interpolating parameters such as `{doc_id}`, and then return that text inside a list.

```python
def format_document(
    doc_id: str = Field(description="Id of the document to format"),
) -> list[base.Message]:
    prompt = f"""
Your goal is to reformat a document to be written with markdown syntax.

The id of the document you need to reformat is:

{doc_id}
"""
    return [
        base.UserMessage(prompt)
    ]
```